**Can I see Claude API spend in tokens as well as dollars? And per key?**

All three breakdowns arrived on June 27, 2024, when the Developer Console added two new tabs, Usage and Cost. Together they showed API usage and billing broken down by dollar amount, token count, and API keys. The release linked the tabs at `console.anthropic.com/settings/usage` and `console.anthropic.com/settings/cost`. The API key breakdown is useful when each service has its own key, because usage and billing can then be traced to a service. On December 4, 2024, Anthropic also added the ability to group by API key on both pages.